Pip prints a lot of noisy text into a Jupyter notebook's stdout during installation, and placing `%%capture` above the install command keeps it out. A pattern shown as bad leaves that out and repeats the command for each package, starting like this:

```python
%pip install anthropic
%pip install foo
%pip install bar
```

The pattern shown as good is `%%capture` followed by the single line `%pip install -U anthropic scikit-learn voyageai`. Both examples come from the style guide of the cookbook-audit skill in the anthropics/claude-cookbooks repository.